**Google Cloud's two Claude offerings and their adaptive thinking APIs**

Claude Models on Google Cloud (Anthropic managed) makes adaptive thinking available through two APIs, the Messages API and Managed Agents. Claude Models on Google Cloud (Google managed) lists it for the Messages API alone. Adaptive thinking is the mode where Claude determines for each request whether to think. In Managed Agents it is always on, while the Messages API lets `thinking: {"type": "disabled"}` turn it off on models that accept that value.